**Q: What's bundled in the MRPeasy plugin for Claude?**

Two components are included. The first, named Mrpeasy, connects to app.mrpeasy.com. The second, mrpeasy-data, is intended for any question, analysis or report that draws on data from a connected MRPeasy account, such as orders, inventory, costs or shipments.

As a whole, the plugin is listed in the Claude plugin marketplace and provides read-only access to a MRPeasy manufacturing ERP account through MRPeasy's MCP server. You sign in with your MRPeasy account, and your MRPeasy user rights set what you can see.